**At most two active certificates per MCP tunnel**

Two is the largest number of active certificates that an MCP tunnel can have. Because of that cap, the deprecated Admin API beta endpoint List Tunnel Certificates, `GET /v1/organizations/tunnels/{tunnel_id}/certificates`, does not paginate its list. (New integrations should use `/v1/tunnels` on the Claude API instead.) This holds even though the endpoint accepts an optional string in the query that suggests paging, namely `page`.